**Q: We've built about thirty specialist agents in Claude Managed Agents. Can a single coordinator have all of them on call?**

Not all thirty. A coordinator, the agent that delegates, lists its roster in `multiagent.subagents.predefined_agents` of a `multiagent_20261001` block (beta), and that list takes up to 20 entries, meaning 20 unique agents. Choose the 20 or fewer that this coordinator's work calls for.

The cap counts distinct agents, not running instances. The coordinator may spawn multiple copies of each rostered agent, so one entry for a file reviewer can serve many files. A separate limit applies to those copies: a session holds at most 25 child threads, idle ones included, and a long session that needs more should archive finished threads.